A retired sergeant who now volunteers at a food pantry is wary of software that follows guidance he cannot see. When a military spouse asks him to help her look for food programs using Claude, he wants to know what is shaping the answers before he passes any of them along.

With the Military and Veteran Family Assistant connector, he can find out. The connector gives Claude a reviewed list of programs for military and veteran families. When a user asks for this kind of help, such as food, child care or jobs and training, Claude first loads notes written by the team that built the connector. Those notes are open to the user: anyone can ask Claude what they say. The sergeant only has to put that question to Claude in the conversation to learn what the builders wrote.